Timing shapes a Claude API stream when the server-side fallback beta hands a refusal to another model. If output was already flowing, the block in progress is closed, a `fallback` block marks the switch, and the fallback model carries on. If nothing had been produced yet, no event is sent until the fallback attempt begins, and the stream then delivers the `fallback` block and the answer. The opening event reflects this: `message_start` carries the requested model after a late refusal and the fallback model after an early one.